Priya maintains an internal dashboard for a logistics company. Her team has been tracking the environments it created through the Claude API in a shared spreadsheet, and the spreadsheet keeps drifting out of date. She wants the dashboard to ask Anthropic directly which environments exist.

The method for this is List Environments, a beta endpoint of the Claude API called with `GET /v1/environments`. It returns environments and supports pagination, which means that a long list arrives in several responses rather than one. Her dashboard can make this call in place of reading the spreadsheet:

```bash
curl https://api.anthropic.com/v1/environments \
    -H 'anthropic-version: 2026-10-21' \
    -H 'anthropic-beta: managed-agents-2026-04-01' \
    -H "Authorization: Bearer $ANTHROPIC_API_KEY"
```

When the response carries a `next_page` token that isn't `null`, further environments are waiting on later pages.